**sra_geo_fetch.py in the nextflow-development skill**

`scripts/sra_geo_fetch.py` handles Step 0, data acquisition, in the `nextflow-development` skill of Anthropic's Bio-Research plugin. This step is only for public GEO/SRA datasets and is skipped when the user has local FASTQ files. The script's `info` subcommand gets study information, `download` with `-i` fetches the data in interactive mode, and `samplesheet` writes a samplesheet from the FASTQ directory. The skill's quick start uses the study accession GSE110004:

```bash
python scripts/sra_geo_fetch.py info GSE110004
python scripts/sra_geo_fetch.py download GSE110004 -o ./fastq -i
python scripts/sra_geo_fetch.py samplesheet GSE110004 --fastq-dir ./fastq -o samplesheet.csv
```